**A production example of compaction combined with memory**

Long conversations and persistence across sessions are separate problems, and a production agent can address each with its own mechanism. One Anthropic product does this: it handles lengthy conversations through compaction (summarizing the context window so work can continue) and carries information between sessions through a pair of memory systems that complement each other. That product is Claude Code.